**Design note: connecting a Claude Code plugin to the outside world**

Our plugin, `my-plugin`, has four needs beyond written instructions. Each maps to a different Claude Code plugin component.

*React to an event.* We want an action after every file edit. Hooks do this: they fire automatically at a point in Claude Code's lifecycle and can run a shell command, an HTTP request, an MCP tool call, a prompt to a model, or a subagent. They go in `hooks/hooks.json` at the plugin root.

*Watch something continuously.* The application's error log should stay in view. A monitor is a shell command that Claude Code launches in the background at session start and keeps alive until the session ends, and whatever it prints reaches Claude as notifications. A `when` field can postpone the launch to the first time a named skill runs.

```json
[
  {
    "name": "error-log",
    "command": "tail -F ./logs/error.log",
    "description": "Application error log"
  }
]
```

*Distribute a command-line tool.* Executables go in `bin/`. As long as the plugin is enabled, Claude Code adds that folder to the `PATH` of the shell where it runs commands. Claude, or a skill's instructions, can then call the tool by name, and the user installs nothing.

*Reach an external system.* An MCP server gives Claude tools from such a system. We declare it in `.mcp.json` at the plugin root, and it appears in `/mcp` as `plugin:my-plugin:db`:

```json
{
  "mcpServers": {
    "db": {
      "command": "node",
      "args": ["${CLAUDE_PLUGIN_ROOT}/server.js"]
    }
  }
}
```